Pavel launches Claude from a terminal app in his home directory, while his robotics project is open in VS Code. He types `/ide` to link the two and gets this message:

```
No available IDEs detected
```

`/ide` is the Claude Code CLI command that connects a session in an external terminal to the Claude Code VS Code extension. When it shows this message, two things need checking. The first is that the extension is installed in VS Code. The second is that the folder where you ran `claude` is open in VS Code.

Pavel has the extension, so the folder is his problem: his home directory isn't the one VS Code has open. He changes to the robotics project's folder, runs `claude` there, types `/ide`, and selects VS Code.